**Q: Before I commit to claude-cookbooks, `make check` is the one to run, correct?**

Correct. The quality-check rule in the CLAUDE.md file of anthropics/claude-cookbooks says to run it before committing:

```bash
make check
```

That command runs a format check plus linting. The Claude Cookbooks repository also has pre-commit hooks, which validate two things: formatting and notebook structure. They are installed during setup with `uv run pre-commit install`, and you can run them across all files with `uv run pre-commit run --all-files`. When the check turns up problems, `make fix` auto-fixes issues and formats the code. Tests have their own command, `make test`, which runs pytest.